A market research tool produces JSON company profiles overnight. Its developer wants to run them in bulk, let Claude reason first, and attach source references to each claim. Adding the references makes every request fail with a 400.

Structured outputs on the Claude API hold a response to a JSON schema through `output_config.format`. They work with the Batches API, streaming, token counting and extended thinking, so the bulk run and the reasoning step are fine. They are incompatible with citations, and that combination is what returns the 400 error. They are also incompatible with message prefilling, meaning starting Claude's reply with your own text.

The developer should remove citations and any prefill from these requests. On Claude Opus 5.6 and Claude Sonnet 5.6, web search does work alongside structured outputs, but the resulting JSON carries no citations.